Lukas copied a notebook example into the backend of his company's internal IT helpdesk assistant. Reviewing it before launch, he sees that the condensed version of each conversation lives only in a Python variable, and he wonders whether to ship it that way.

The example is `InstantCompactingChatSession` from the Claude Cookbook recipe "Session memory compaction", which uses the Anthropic Python SDK and `claude-sonnet-4-6`. The class builds session memory, the compacted form of the conversation, in the background. It holds that summary in an attribute set up in the constructor:

```python
self.session_memory = None
```

Keeping the summary in memory is a choice made for the demo. The recipe says that in production you would write it to a file such as `session_memory.md`. Lukas should therefore add a step that writes the summary to a file when it is created or updated.